Seven products make up the list of supported tools: Microsoft 365, Google Workspace, Docusign, Canva, HubSpot, PayPal, and Intuit QuickBooks. A small business that runs on any of these can connect them to Claude through a single Anthropic package of connectors and workflows. That package is called Claude for Small Business.